**`environment_id` reference card**

`environment_id` sets where sessions run in the Claude Tag API (beta, Claude Enterprise only).

- **Spellings:** `environmentId` in Java, `environmentID` in PHP, `EnvironmentID` in C# and Go.
- **Values:** the ID of an active environment (`env_`) or of a self-hosted runner pool (`ccpool_`).
- **Exception:** a restricted pool has separate rules.
- **Checking:** the API checks the value only on write, and responses keep returning it if the environment changes afterward.